**For long agent loops on the Claude API, I assumed context editing would match compaction on savings. Did it?**

Not in Anthropic's issue-triage measurements, which used an earlier Claude model without preserved thinking. Context editing, the feature that clears stale tool results, changed nothing on the long run, where compaction saved 32%. On the short run of 20 issues it added 73% to the cost. Clearing isn't free: every clear costs a cache write, meaning the affected part of the prompt is written to the cache again instead of read from it. If you use context editing, have it clear in a few large batches so you pay for fewer of those writes.